A restaurant-supply wholesaler is hosting an ordering agent on Kubernetes, and the database administrator has sent the developer a question: what exactly should be created on the company's PostgreSQL server?

The self-hosted Claude Managed Agents server needs its own login role and a database that the role owns, on PostgreSQL 16 or later. The developer first generates a password with `openssl rand -hex 32`. The administrator then connects to the database server, for example with `psql`, and runs this SQL with that password in place of `...`:

```sql
CREATE ROLE cma_server LOGIN PASSWORD '...';
GRANT cma_server TO CURRENT_USER;
CREATE DATABASE cma_server OWNER cma_server;
```

No tables are written by hand, since the `cma-server` Helm chart applies the schema. The same password later goes into the Kubernetes Secret `cma-server-db` as `PGPASSWORD`.